# How to page through Message Batches with cursors

The Claude API's List Message Batches endpoint (`GET /v1/messages/batches`, in the beta reference) uses cursor pagination. A cursor is the ID of an object that marks a position in the list, and the endpoint takes it through one of two optional query parameters. With `after_id`, you receive the page immediately after the named object. With `before_id`, you receive the page immediately before it.

**Step 1. Choose a page size.** Set `limit` to a number between `1` and `1000`. If you omit it, each page holds up to `20` batches.

```bash
curl "https://api.anthropic.com/v1/messages/batches?limit=100" \
    -H 'anthropic-version: 2026-10-21' \
    -H "Authorization: Bearer $ANTHROPIC_API_KEY"
```

**Step 2. Check `has_more`.** This boolean in the response tells you whether further results exist in the direction you requested. When it is `false`, there is nothing left to fetch in that direction.

**Step 3. Move forward.** Copy `last_id` from the response, which is the ID of the final item in the `data` array, and send it as `after_id`. Here the shell variable `LAST_ID` holds that value:

```bash
curl "https://api.anthropic.com/v1/messages/batches?limit=100&after_id=$LAST_ID" \
    -H 'anthropic-version: 2026-10-21' \
    -H "Authorization: Bearer $ANTHROPIC_API_KEY"
```

Repeat steps 2 and 3 until `has_more` is `false`.

**Step 4. Move back when needed.** To return to the previous page, take `first_id`, the ID of the opening item in `data`, and send it as `before_id`. The pairs are easy to cross: `last_id` goes with `after_id`, and `first_id` goes with `before_id`.